**Q: We've changed our agent several times. Looking at an old Managed Agents deployment run, will the agent field show today's version or some unresolved "latest" pointer?**

Neither. The `agent` field on a deployment run, as returned by `GET /v1/deployment_runs` in the Claude API's Managed Agents beta, is a snapshot taken at fire time. It is always fully resolved, because deployments pin an agent together with a version. The object has `type: "agent"`, the agent's `id` and a numeric `version`:

```json
"agent": {
  "id": "agent_011CZkYqphY8vELVzwCUpqiQ",
  "type": "agent",
  "version": 1
}
```

In this example, the run fired with version 1 of that agent, and you can read that directly from the record.